**`page` on List Tunnels**

`page` is an optional string query parameter of List Tunnels (`GET /v1/tunnels`) in the Claude API's Tunnels API. It takes a pagination cursor, an opaque value that marks where the next page of results begins. The cursor comes from the `next_page` field of a previous list response and is not a page number. The Tunnels API is in research preview, requires `anthropic-beta: mcp-tunnels-2026-06-22`, and may change without a deprecation period.